# Worked Example: From Spec to Plan for Claims Status Self-Service

Anthropic's AI-native SDLC playbook (Louis Claxton, August 21, 2026) follows a sample feature that lets customers see claim status in a portal. The idea starts as `intent.md`, a short proto-spec.

In the Design stage, the product owner prompts Claude to read that file and write a requirements and design spec for fitting it into the existing codebase. The sample prompt tells Claude to use its available skills so the result meets brand guidelines, security policies and UX standards, to document it as `spec.md` for engineering, and to describe areas of concern, "especially where you cannot satisfy contradicting policies."

An engineer then gives both files to Claude Code in plan mode and asks for a plan covering files, sequence and proving tests. The playbook's result has four sections:

```markdown
# Plan: claims status self-service (from intent.md 2026-06-02)

## Files that change
portal/src/claims/StatusPanel.tsx (new), claims-api/routes/status.py,
claims-api/tests/test_status.py

## Order of work
1. Add the status endpoint behind existing auth.
2. Panel against the endpoint.
3. Wire into the portal nav.

## Risks
The claims-core API rate-limits at 50 rps; the panel must cache.

## Proof
test_status.py covers the four claim states; screenshot matches the
approved mock.
```

Before approving, the engineer asks what the change might break, where the riskiest step lies and what options Claude rejected. The bar is that a colleague who missed the conversation could implement from this document alone.

All of this is design review, and it happens before any code exists, while changing course means editing a document. Plan mode enforces the order, since Claude cannot edit files until the engineer accepts. The plan, its revisions and the person who accepted it are logged. A routine change needs only the engineer's approval; one the organization classes as higher risk goes to a tech lead or architect.